All outbound traffic at a shipping company goes through a proxy. A developer there already has `ALL_PROXY` set, but Claude Code isn't picking up the organization's policy from the claude.ai console.

That policy is Claude Code's server-managed settings (Teams and Enterprise plans), fetched from `api.anthropic.com`. When the fetch needs a proxy, `HTTPS_PROXY` must be set, even if `ALL_PROXY` already names the proxy. Three places work:

- An endpoint-managed `env` block, delivered through MDM or `managed-settings.json`, which requires Claude Code v2.1.223 or later
- The shell environment
- User settings

Putting the variable only in the server-managed `env` block doesn't help the fetch, because Claude Code withholds a cached `HTTPS_PROXY` until the server confirms the payload. The developer can fix her own machine through her shell or user settings, while her administrator can cover the whole fleet through MDM.